To count tokens per department, a university IT group built a small relay that forwards chat requests to the Claude API and handles nothing else. Its course-advising agents have worked through the relay all term, yet saving one with a just-released model returns `model is not supported`.

The relay is the likely suspect. Their self-hosted Claude Managed Agents server uses the `anthropic` value of `inference.provider`, with the relay named as a gateway in `ANTHROPIC_BASE_URL`. Under `anthropic`, the server learns about a model newer than its release from the provider's model list, and a gateway in that variable might not serve the list. Without finding the model, the server fails the save.

The group can use the model without the list by adding a model entry to the server's settings and restarting the servers. That entry should set `effort_default`, or the model can inherit an earlier model's default effort level.